Billing for server-side fallback follows the model behind each attempt. This beta feature of the Claude Messages API runs a request again on a fallback model when a safety classifier declines it, so a single call can hold several attempts. Each is billed at its own model's prices. If a request names `claude-opus-5-5` and `claude-opus-5` takes over, the Claude Opus 5 attempt is priced as Claude Opus 5, not as the requested model. The server-side fallback pricing documentation explains how to read the charges.